Sometimes you want more than one Claude Code session to work from the same to-do checklist of pending, in-progress and completed steps. In sessions with the task-tracking tools, Claude Code supports this through a named directory under `~/.claude/tasks/`. You choose the name at launch, as in `CLAUDE_CODE_TASK_LIST_ID=my-project claude`, where `my-project` is the name. The variable that controls task list sharing is `CLAUDE_CODE_TASK_LIST_ID`.